A developer at an architecture firm is listing which secrets to guard after connecting Claude to the project-drawings server. He figures that because traffic is encrypted end to end from Anthropic to the firm's proxy, stolen credentials can't reveal any requests.

For an MCP tunnel in Claude Enterprise, the TLS session doesn't stop an attacker who impersonates the proxy. Three sets of credentials each suffice to run a proxy that Anthropic trusts and read requests, OAuth tokens included:

| Credentials | Reason |
| --- | --- |
| Connect token plus setup token | They let the attacker add their own certificate authority (CA). |
| Connect token plus a private key | Either the CA's key or the server certificate's key works. |
| An Owner's account | An Owner or Primary Owner can create both tokens, so the claude.ai session suffices by itself. |

His list should therefore cover both tokens, both private keys, and every Owner account.